**`ant beta:worker poll --on-work` and the spawn script**

`ant beta:worker poll --on-work` is the `ant` CLI command that polls a self-hosted Claude Managed Agents environment and calls your spawn script once per claimed work item, with the item as JSON on stdin. It does not set `ANTHROPIC_WORK_SECRET`, the per-session credential. The script must extract the secret, export it and forward it to the container:

```bash
#!/bin/bash
ANTHROPIC_WORK_SECRET="$(jq -r '.secret // empty')"
export ANTHROPIC_WORK_SECRET
exec docker run --rm \
  -e ANTHROPIC_SESSION_ID -e ANTHROPIC_WORK_ID -e ANTHROPIC_ENVIRONMENT_ID \
  -e ANTHROPIC_BASE_URL -e ANTHROPIC_WORK_SECRET \
  my-sdk-worker-image
```